A podcast platform turns long transcripts into show notes, and its developer chops each transcript into small pieces because he assumes that only some Claude Sonnet versions accept very long input. All four current Sonnet models on the Claude API share the same limits: a 1M-token context window, which is how much input the model can take in, and 128K max output tokens. All four are Active.

Their aliases, the exact identifiers to use with the API, are:

- `claude-sonnet-5-6` for Claude Sonnet 5.6
- `claude-sonnet-5-5` for Claude Sonnet 5.5
- `claude-sonnet-5` for Claude Sonnet 5
- `claude-sonnet-4-6` for Claude Sonnet 4.6

A transcript that fits within the 1M-token window needs no chopping on any of them, including Claude Sonnet 4.6, so he can drop the per-version splitting rules.